Owners of a desktop 3D printer ask the manufacturer's assistant about nozzle temperatures and bed leveling, and some replies quote settings for the wrong model. The first proposal is a reviewer agent that proofreads each reply.

For a Claude Managed Agents (beta) agent that answers one question at a time, a reviewer is an extra pass that multiplies the cost of every answer. Accuracy is better sought inside the one agent. It needs the documents and tools the questions call for, here the manuals for each printer and a way to read them, and a `system` prompt instruction to check its own work before it replies. In the Python SDK:

```python
agent = client.beta.agents.create(
    name="Printer support",
    model="claude-opus-5-6",
    system="Answer from the printer manuals. Before replying, check your work: confirm the printer model and every setting you cite.",
    tools=[{"type": "agent_toolset_20260401",
            "default_config": {"permission_policy": {"type": "auto"}}}],
)
```